**Code review: a JavaScript token step for Claude API Workload Identity Federation**

A pull request adds Workload Identity Federation (WIF) to a GitHub Actions workflow, so that the job can swap a GitHub identity token for an Anthropic access token. The author submitted this fragment and declared no `permissions` block anywhere in the workflow:

```yaml
- name: Fetch GitHub OIDC token
  uses: actions/github-script@v8
  with:
    script: |
      const fs = require('fs');
      const token = await core.getIDToken('https://api.anthropic.com');
      fs.writeFileSync('/tmp/gha-jwt', token);
```

**Comment 1, blocking.** The workflow never grants `id-token: write`. GitHub issues identity tokens only to jobs that explicitly ask for them, so please add the following to this job or to the top of the workflow:

```yaml
permissions:
  id-token: write
  contents: read
```

**Comment 2, approved.** The step itself is right. `actions/github-script` offers `core.getIDToken(audience)` as the JavaScript way to get the token, with the same capability as calling the runner's token URL through curl. The script requests the token and writes it to `/tmp/gha-jwt`.

**Comment 3, for the author's reference.** The argument `https://api.anthropic.com` is the audience, and it shows up as `aud` in the decoded token. The other claims describe the run: `iss` is `https://token.actions.githubusercontent.com`, and the token also has `sub`, `repository`, `repository_owner`, `ref`, `sha`, `workflow`, `actor` and `event_name`. A push to the main branch would carry `"ref": "refs/heads/main"` and `"event_name": "push"`. The Anthropic federation rule, which decides which runs may authenticate, matches against these claims, so compare its conditions with the values this workflow will produce.